Lena tests firmware tooling and has been copying session identifiers from her terminal into a notes file by hand. She also wants her test to run against a particular branch.

A Bash script around the Claude Code CLI handles both for a self-hosted environment, where cloud sessions run on your own runner image (public beta, Team and Enterprise plans). Run from a git checkout, it creates the session and pulls the ID out of the JSON line with `jq`:

```bash
: "${TEST_REPO_REF:=main}"
create_json=$(claude -p "$TURN1" --environment "$CLAUDE_TEST_ENVIRONMENT_ID" \
  --ref "$TEST_REPO_REF" --output-format json < /dev/null)
SESSION_ID=$(jq -er '.session_id' <<<"$create_json")
```

`TURN1` is the prompt, and `CLAUDE_TEST_ENVIRONMENT_ID` is the environment's `ccpool_...` ID. `--ref` pins the checkout to a named ref, so Lena sets `TEST_REPO_REF` to her branch; left unset, it defaults to `main`. Both `--environment` and `--ref` require Claude Code v2.1.224 or later on the machine running the script.